**File references in `SKILL.md`**

`SKILL.md` is the main file of a skill that an MCP server serves to Claude through the Skills extension. When it mentions another file in the same skill, it uses a plain relative path. For a `pdf` skill with a template in its `templates` folder, the reference is written like this:

```text
templates/form.md
```

Claude uses that file only if the server also listed it in the skill's entry and its bytes match.